The AI Fluency for pK-12 Train the Trainer kit on Claude Academy has a prerequisite. It is written on the assumption that whoever facilitates the workshop has already developed their own AI fluency. An educator who has not yet taken the main course, AI Fluency for pK-12 Educators, is told to begin with that course and only afterward move on to the trainer materials.